Narrowing a Claude Tag workspace listing to a single Slack workspace in Terraform relies on Slack's own identifier, such as `T0123ABCD`, and not on the `id` that Claude Tag assigns. A workspace that is set up comes back alone; one that is not set up produces no result at all. In the Anthropic Terraform provider, that filter is the `slack_workspace_id` argument of `anthropic_beta_claude_tag_slack_workspaces`, and the matching value appears on each workspace object as `slack.workspace_id`.

```hcl
slack_workspace_id = "T0123ABCD"
```